**403 `missing_scope` when calling the Claude for Government Analytics API. Do I need a new key?**

It depends on which scope the error names.

For `read:analytics`, the key is the problem. Use one from the organization's **Admin API keys** page that was created with **Usage and cost reports** selected. A key from the tenant admin portal is a different kind, a tenant usage key.

For `read:compliance_activities`, a new key won't help. That error, and the 404 `no such Compliance API endpoint`, mean the request went to the Compliance API's address. Send it to the Analytics API's address on your Claude for Government host instead: `/gateway-api/v1/organizations/analytics/usage` for token usage or `/gateway-api/v1/organizations/analytics/cost` for estimated cost. You can copy the full address from **Settings > Admin API keys**, under **Calling the Analytics API**.